Elena, a release engineer, has watched Claude survey her channel's tools and is puzzled that it stopped to ask how her team announces an outage, since that seemed settled already. This is the gate that ends Phase 0 (Discover) of the `oncall-setup` skill in Anthropic's oncall-kit. Claude posts the capability map, which links slots such as `logs` and `pager` to connected tools, and asks three numbered questions. Elena is asked to confirm or correct each binding, to name any alert channels Claude couldn't discover, and to say how an incident is declared today: thread convention, per-incident channel, pager object or ticket. The skill makes the third question mandatory even if it was answered earlier, because "a guessed declaration convention poisons everything downstream." Claude is told not to proceed past the gate.